Key Financials is the bottom-left quadrant of the first page in Anthropic's fsi-strip-profile skill, which creates investment banking strip profiles (company profiles) and belongs to the investment-banking plugin of the anthropics/financial-services repository. The quadrant covers revenue, EBITDA, margins, EPS and free cash flow. It also includes valuation: market cap, enterprise value and multiples. The skill attaches a condition on presentation, which is that the figures appear as a table or as a chart, not both.